# Questions and answers on developing a Zoom Team Chat bot

The answers below come from the Team Chat webhook guide in the partner-built Zoom plugin for Claude. A webhook here is a POST request that Zoom sends to the bot's server when an event occurs.

**How can Zoom reach a server running on a laptop?**
For local development the guide uses ngrok, which exposes a local server at an HTTPS address. Run `npm install -g ngrok` to install it and `ngrok http 4000` to expose the server. The resulting HTTPS URL, ending in the `/webhook` path, is then copied into Zoom Marketplace.

**What should be recorded when a webhook arrives?**
The recommended log line has the event name plus three details: an ISO timestamp, the account ID and the user ID.

```javascript
const { event, payload } = req.body;

console.log(`[Webhook] ${event}`, {
  timestamp: new Date().toISOString(),
  accountId: payload.accountId,
  userId: payload.userId
});
```

**How does the bot know which button a user clicked?**
A click produces the `interactive_message_actions` event, and the field to inspect is `actionItem.value`, which the developer defined when creating the button. The guide's example switches on that field, sending one chatbot reply for `'approve'` and another for `'reject'`. Any other value falls to a default case that logs it as an unknown action, and the handler finishes with status 200.

**Which habits does the guide treat as best practice?**
It names five: always verify signatures, respond quickly, handle all events gracefully, log webhook activity, and use environment variables for secrets.